**Q: I'm cost-conscious. Will a broken file or repository mount burn tokens in Claude Managed Agents before anyone notices?**

It won't. Creating a session resolves the session's resources, and that happens before any tokens are used. A bad mount therefore surfaces at `sessions.create()`, ahead of the agent doing any work.

For your runtime code, this means session creation is the step to check for mount problems. If a `github_repository` mount is misconfigured, expect to hear about it there, fix it, and create the session again. One limit to keep in mind: although creation resolves resources, it does not itself provision the sandbox, the container in which the agent's tools execute.